# The Anthropic Terraform Project's Contributor License Agreement: Purpose and Basic Bargain

A contributor license agreement (CLA) is a document in which a person or entity contributing work to a project accepts stated terms about the intellectual property in that work. The GitHub repository `anthropics/terraform-provider-anthropic` holds such a document in the file `CLA.md`, titled the Individual Contributor License Agreement, version 2.2. It applies to the Anthropic Terraform project, which Anthropic, PBC owns and manages. According to the agreement, Anthropic must have a signed CLA on file from each contributor so that the intellectual property license granted with contributions is clear.

The agreement describes itself as protecting both sides. In its words, it is "for your protection as a Contributor as well as the protection of the Company and its users," where the Company is Anthropic, PBC. It also says that it does not change a contributor's rights to use their own contributions for any other purpose.

The central exchange has two parts. The contributor accepts the terms for contributions submitted to Anthropic, PBC, both present and future ones. In return, Anthropic agrees not to use those contributions in a way that is contrary to the public benefit or inconsistent with its bylaws in effect at the time of the contribution.

Ownership stays with the contributor. Version 2.2 states that contributors reserve all right, title and interest in their contributions. The one exception is the license that the agreement itself grants, which goes to Anthropic, PBC and to recipients of the software that Anthropic distributes.